**Q: Is there a standard outline for a Claude API cost-optimization report, or do I structure it however I like?**

The `/claude-api cost-optimize` workflow fixes the section order and the shortlist's required columns, and leaves the rest flexible. The order is:

1. Scope, quality bar, baseline, platform, and pages fetched, with dates.
2. Token profile.
3. Ranked shortlist of levers (cost-reduction techniques), captioned "ranked by savings ceiling, not application order."
4. Proposed changes, one diff per lever.
5. Levers skipped and why, including any dropped for platform availability.
6. Next step or approvals needed.

The final section holds whichever applies: a request for a measurement budget, an eval that must exist first, or "no changes recommended".